`BetaPluginShare` is an object in the Claude Platform's beta organization API. Each `BetaPluginShare` stands for a single share that the owner of a member-owned Plugin has given. The member who gave that share is identified through the Plugin itself, because the Plugin's `owner` is the member who gave it.